Structured outputs covers two features: strict tool use (`strict: true` on a tool) and JSON outputs (`output_config.format`). Neither is offered for Claude Fable 5.2 or Claude Mythos 5.2 in an organization with customer-managed encryption keys (CMEK). Requests there omit both settings. To get a tool call, they keep `tool_choice` at `auto` and name the tool in an instruction. Validation of the output or of the tool input becomes the job of the organization's own code.